A data engineer has moved her coding work to a remote Linux machine. Her Claude Desktop sessions over SSH now sign in to Amazon Bedrock with the AWS profile stored on that machine. Tidying her laptop, she considers deleting its AWS profile, since it looks redundant.

She should keep it. In a Claude Desktop SSH remote session on Amazon Bedrock, the Claude Code engine signs in with the host's profile, but three things continue to use the profile on the device: session titles, tasks, and the connection test. The laptop's profile and the host's profile each have work to do, so both stay in place.

Signing in with the host's profile requires Claude Desktop 7.37095.0 or later, and the host must be Linux or macOS.